**Fixed concurrency for timed eval runs**

Fixed concurrency means running an eval with a set amount of parallelism that stays constant from run to run. It is the rule for timed runs, those whose purpose is to measure the latency of a Claude-powered app. During an eval hill-climb with a latency goal, where the app is changed and a fixed eval is rerun, these timed runs should hold concurrency at a fixed level and should not max it out.